**Approving a connector's write tool for a task**

A person working in a task or chat outside Auto can approve a write tool of the built-in GitHub or Microsoft 365 connector for the task at hand. Some tools keep asking on every use: those that send messages or change events, and any other tool that `toolPolicy` sets to `ask`. Third-party (3P) deployments of Claude Desktop gained this on 2026-12-15 with v19.28495.1, which put the option on approval cards under the label "Allow for this task".